When a Claude agent searches or uses tools, it goes through several rounds of tool calls and iterative changes, and a fresh API call is typically needed at every step. Because the work is spread over so many calls, Anthropic recommends caching the frequently used context between them to improve performance. That capability is prompt caching, and Anthropic names agentic search and tool use as one of its use cases.